**Q: Am I right that Claude can go through a client's history via Zocks and flag things like tax or estate planning topics?**

Yes, according to the Zocks listing in the Claude marketplace. Zocks gives Claude context drawn from financial advisors' client data, including meeting insights and the goals and concerns captured across client interactions. The listing says that with access to this context, Claude can analyze client history to surface tax considerations, estate planning signals and other insights specific to a client. It describes these as points that advisors "may want to explore further."